Chat history in a wine pairing app passes through a custom storage schema that keeps only the fields its developer recognized. First questions work, but a second question after an online lookup is rejected with status 400.

With the web search tool in the Claude Messages API, two encrypted fields must go back in multi-turn conversations: `encrypted_content` on each `web_search_result`, and `encrypted_index` on each citation of type `web_search_result_location`. A missing or modified `encrypted_content` makes the request fail with a 400 validation error. The fix is to store the assistant's content blocks whole and send them back exactly as received. In the Python SDK:

```python
tools = [{"type": "web_search_20250305", "name": "web_search"}]
messages.append({"role": "assistant", "content": response.content})
messages.append({"role": "user", "content": "And for a vegetarian main?"})
response = client.messages.create(
    model="claude-opus-5-6",
    max_tokens=4096,
    messages=messages,
    tools=tools,
)
```